**Decision guide: how Vambe chose a model for agents that take actions**

Vambe's choice of Claude, as told in the Claude Platform case study on the company, followed from what its product has to do. The questions below retrace that reasoning.

**What must the model do?** Vambe, a small Chilean software startup serving mid-sized Latin American businesses, runs sales conversations inside WhatsApp and Instagram. Its platform also qualifies leads, schedules appointments and completes transactions, connecting to existing customer relationship management systems (CRMs), booking tools and payment processors. The model therefore has to act as well as reply.

**Which tasks matter in a comparison?** Vambe's team tested multiple models during development. The capabilities that mattered most were checking inventory databases, calculating pricing, booking appointments, updating CRMs and processing payments. The case study reports that Claude consistently outperformed on them, without naming the version tested.

**What does an error cost?** Function calling is the means by which an agent executes such actions. Co-founder Diego Chahuán said that a misunderstood or wrongly executed function call does more than break the conversation, because it costs the customer money or damages their reputation.

**What decided it?** In Chahuán's words, "The main difference was function calling reliability." He added: "Claude got this right far more consistently than other models."

**What changed for the team afterward?** Debugging shrank from 40% of the engineering workload to 10%, which released 120 hours per month for feature development. Onboarding a customer took three days, down from seven.